After a merger, an elevator-maintenance software company has accounts in more than one cloud. The developer of its service-report summarizer asks where an encryption key must live for Claude Platform to use it.

Customer-managed encryption keys (CMEK) can come from three key services. In the Admin API, the `type` value inside `provider_config` selects one: `"aws"` for AWS KMS, `"gcp"` for Google Cloud KMS, and `"azure"` for Azure Key Vault. The order matters too. The team first creates the key in the chosen service and keeps the values that the setup steps say to copy. It then adds the key to Claude Platform as an external key, using an `org:admin` access token. With the Python SDK and AWS KMS:

```python
import anthropic

client = anthropic.Anthropic()

external_key = client.organization.external_keys.create(
    display_name="<friendly-name>",
    geo="us",
    provider_config={"type": "aws", "kms_arn": "<key-arn>"},
)
```